**Q: I assume moving from Standard/Premium to the new Claude Enterprise seats means a fresh org, so we'll redo SSO and issue new Compliance API keys. How much time should I set aside for that?**

None, because no new org is created. Your company's Claude Enterprise organization stays the same through the seat migration, with the same organization ID and UUID. All user accounts and sessions remain. SSO configuration and domain verification are org-level settings that the seat change doesn't affect. Compliance API access and existing keys keep working, since the Compliance API does not reference seat types. Admin roles and permissions are also unchanged, as are your feature and capability toggles.